**Textbook passage: replacement semantics in Claude Managed Agents session updates**

`sessions.update()` changes the `agent.tools` and `agent.mcp_servers` of an existing session whose status is `idle`. Each array in the request is the complete new state of that field, and nothing is merged with the previous value. Appending one tool therefore takes three steps: `GET` the session, modify the list, and `POST` it back.

The following Python call describes a session with the built-in toolset and one MCP server:

```python
client.beta.sessions.update(
    session.id,
    agent={
        "tools": [
            {
                "type": "agent_toolset_20260401",
                "default_config": {"permission_policy": {"type": "auto"}},
                "configs": [
                    {"name": "web_fetch", "enabled": False},
                    {"name": "web_search", "enabled": False},
                ],
            },
            {"type": "mcp_toolset", "mcp_server_name": "linear"},
        ],
        "mcp_servers": [{"type": "url", "name": "linear", "url": "https://mcp.linear.app/sse"}],
    },
)
```

In the first entry, `default_config` sets the permission policy to `auto`, and `configs` disables `web_fetch` and `web_search` by name. Both keys have to be repeated in later updates, as does the `permission_policy` of any custom tool. An array that lacks them returns the policy to `always_allow` and restores the web tools.

The second entry works together with `mcp_servers`: its `mcp_server_name`, `linear`, matches the `name` of the server entry, which supplies the URL. A tool or server that the session had before this call and that the arrays do not list is no longer part of its configuration.

The permission policy set this way is a session-local override. It does not propagate to the agent object and creates no new agent version.